A gateway placed in front of Microsoft Foundry receives the same credential from the Claude Office add-ins that the Foundry resource would get: either the API key in the `x-api-key` header or, under keyless sign-in, the individual user's Microsoft Entra ID token in `Authorization: Bearer`. The other headers are unchanged too. What differs is the address. Requests that normally go to `https://<resource>.services.ai.azure.com/anthropic/v1/messages` arrive at the gateway's base URL followed by `/v1/messages`. The manifest parameter that causes this redirection for all Foundry requests is `azure_base_url`.